Multi-person editing in Claude Design means two or more people editing the same design project at the same time. It is a known limitation: support is still basic and may not work reliably. Claude Design, the feature for creating designs, prototypes and one-pagers by chatting with Claude, does let you share a design so that others can view, comment on or edit it. The caveat concerns simultaneous editing.